An OpenTelemetry export target set up in a Claude API organization does not necessarily stay enabled, since the API can disable it. To check whether a given telemetry destination is still enabled, call the beta Retrieve a Telemetry Destination endpoint, `GET /v1/organizations/telemetry_destinations/{destination_id}`, and read the `state` object in the reply. A value of `{"type": "enabled"}` means that the destination is enabled.